"Show me Walmart's 2025 credit card spend" is the kind of request that can be asked in everyday language and answered with a structured data table. That sample question comes from the Claude marketplace listing for the Carbon Arc MCP Server, where asking such questions and receiving tables in return is named as one of the server's core functions.